**Q: A colleague told me the Knowledge Catalog plugin for Claude is only a search tool for finding datasets. Is that all it does?**

No, its listing describes a wider scope than search. Knowledge Catalog is a plugin in the Claude plugin marketplace on claude.com, and the listing's own description reads: "Connect to Knowledge Catalog to discover, manage, monitor, and govern data and AI artifacts across your data platform". Discovery, which is the part your colleague has in mind, is one of four activities named there. The other three are managing, monitoring and governing. The listing also names AI artifacts alongside data as the things the plugin works with, and it says the reach extends across a user's data platform.